# Troubleshooting: the Office add-in still contacts Anthropic domains on a Vertex AI gateway

**Symptom.** An organization routes the Claude for Microsoft 365 add-ins to Google Cloud Vertex AI through LiteLLM, a third-party proxy that Anthropic does not endorse, maintain or audit. Network logs still show connections to `pivot.claude.ai` and `claude.ai/api/`.

**Check the route.** The example Vertex AI entry in LiteLLM's `config.yaml` looks like this, with your own project ID substituted:

```yaml
model_list:
  - model_name: claude-opus-4-7
    litellm_params:
      model: vertex_ai/claude-opus-4-7
      vertex_project: your-gcp-project-id
      vertex_location: us-east5
```

**Cause.** The connections are expected, even when inference runs through your own infrastructure. The add-in loads its interface from `pivot.claude.ai` and evaluates feature flags at `claude.ai/api/`. Both carry operational telemetry, such as which features are used, performance timings and error rates. Neither carries prompts or Claude's responses. If your organization manages the add-in from the Enterprise Admin Console, members' connections also carry account details.

**What Anthropic can reach on Vertex AI.** Directly or through a gateway, collection follows the platform's terms, as it does on Amazon Bedrock. Your Google instance, with its prompts and outputs, is not accessible to Anthropic, and Anthropic does not train generative models with that content or put it to other uses. Anthropic can access metadata such as token counts and tool use, which it uses for analytic and product-improvement purposes.

**If you want your own record of activity.** Configure a custom OpenTelemetry collector, an endpoint in your own infrastructure that receives an audit trail. The trail includes prompts, tool inputs, tool outputs and document references. Four keys configure it: `otlp_endpoint`, `otlp_headers`, `otlp_resource_attributes` and `otlp_attr_max_chars`. The collector endpoint also has CORS requirements to meet. For what your gateway or cloud provider logs, ask your IT team.